The code `async_tools_unsupported` covers two session-creation errors in Claude Managed Agents (beta), and the message text distinguishes them. A message containing `does not support async tools` names a model, so choose a supported one. A message containing `is not available for this session` means that Anthropic doesn't offer async tools to the caller or for the session's configuration, or has stopped offering them, so contact support. Omitting `async_tools` fixes both. That field is `asyncTools` in Java and PHP, and `AsyncTools` in C# and Go.